**Q: I'm new to large migrations. The Claude Code Migration Kit keeps talking about a "judge." What is that, and why build it before translating anything?**

A judge is a single harness that evaluates the original code and the port on equal terms. With it, "are we done?" gets a mechanical answer instead of a feeling. The kit's 00b judge-setup prompt says the migration has no exit condition until a judge exists.

The kit treats the original code as the executable spec and the judge as the way you query that spec. It gives two reasons to build the judge early: the old code still runs, and nothing has been translated yet that could bias the work.